**How many conversations stand behind the 101,000-token cache results?**

Two per model, each about 101,000 tokens long, and the pair agreed for Claude Fable 5.1, Claude Opus 5.5, Claude Sonnet 5.5, and Claude Haiku 5.5. The requests defined no tools, used adaptive thinking at each model's default effort, and combined a breakpoint on the system prompt with automatic caching on the 5-minute cache. Those conditions describe Anthropic's Messages API test of one change to a long conversation, measured on October 20, 2026.